An organization might want one body of memory that its agents can read but not change, alongside separate per-user memory that agents can both read and write. Anthropic offers this arrangement, a read-only org-wide store and read-write per-user stores, as an example of access scopes. Sharing a store across multiple agents under different scopes is a capability of memory in Claude Managed Agents.